A solicitor in Manchester writes a short weekly briefing for colleagues and wants two British regulators in it, one of them the financial services regulator. He needs to know which subscription method will hold up for each.

The source catalog for the reg-feed-watcher skill in Anthropic's claude-for-legal regulatory-legal plugin treats them differently (URLs verified as of May 2026). The ICO has multiple RSS feeds at `https://ico.org.uk/global/rss-feeds/`, with separate feeds for news, enforcement actions and its blog, so he can choose the ones he wants.

The FCA, which covers UK financial services rules, enforcement and warnings, is less certain. Its feed address, `https://www.fca.org.uk/news/rss.xml`, is marked "verify". The catalog says RSS was historically offered, and that email alerts at `fca.org.uk/newsletters-emails-sign-up` are the supported channel. He should test the feed before depending on it.